**The new name is showing, but only test users can link**

Customers see a Linked billing app's updated name, yet anyone outside the **Test users** list still can't link, and the review has already finished. That combination means Anthropic turned down the change to the live app. The edit stays as saved while the in-review limits carry on, including the testing rules for spend caps ($50 USD at most, with a cap required at linking). The Claude Console labels this state **Not approved**. Linked billing belongs to Claude Platform OAuth, which is in beta.